Analysts at a satellite imaging company want Claude's work in their Slack channel to run on the company's own runner machines, while other channels use a regular environment. The Java developer expects two different fields and finds only one.

One field covers both cases. In the Claude Tag API (beta, Claude Enterprise organizations only), `environment_id` decides where sessions run. Java spells it `environmentId`, PHP uses `environmentID`, and C# and Go use `EnvironmentID`. It accepts two kinds of ID:

- An active environment's ID, which starts with `env_`
- A self-hosted runner pool's ID, which starts with `ccpool_`

The analysts' channel gets the `ccpool_` ID. If the pool is a restricted pool, separate rules apply. The API checks the value only at write time, and if the environment changes afterward, responses continue to return the stored ID.